**Q: Once the trading monolith in Anthropic's Code Modernization Playbook is split, how do the order and risk pieces talk to each other?**

A: They communicate asynchronously through events. In the playbook's illustrative microservice code, `OrderService` is a REST controller whose `createOrder` method carries `@CircuitBreaker(name = "order-creation")`. It saves the order with status `PENDING_RISK_CHECK`, publishes an `OrderCreatedEvent` and returns an accepted response:

```java
eventPublisher.publish(new OrderCreatedEvent(order));

return ResponseEntity.accepted().body(OrderResponse.from(order));
```

A separate `RiskService`, which has its own data store, picks up that event in a handler annotated `@EventListener` and `@Async`:

```java
@EventListener
@Async
public void handleOrderCreated(OrderCreatedEvent event) {
```

After assessing the order, the handler publishes a `RiskApprovedEvent` if the assessment is approved and a `RiskRejectedEvent` otherwise.